**Q: My work is mostly in tribal court, which never matches the dropdowns in legal tools. What does Anthropic's employment-legal plugin do with a practice like mine during setup?**

It asks you to describe the practice in your own words. The cold-start-interview skill in the claude-for-legal employment-legal plugin lists tribal court among practices outside its standard categories, along with international arbitration, public international law, amicus-only work, academic consulting, pro bono panels, military justice and maritime. Claude is told to build your profile from your free-form description and to flag which template fields were filled, which were adapted, and which were left empty because they don't apply.

The skill states its reasoning directly: "A profile built from a forced fit is worse than a sparse profile built from what's actually true."